**After a Claude Tag channel removal: timing and status codes**

Channel removal in the Claude Tag API, which is in beta for Claude Enterprise organizations, takes effect in two stages. The Slack channel's settings and Bundle attachments are gone at once, and the rest of the data is deleted in the background. From the moment of removal, requests that use the channel's ID return `404`. If the removal request itself returns `400`, check the channel removal rules.